`Notification` is the hook event that Claude Code fires when Claude is waiting for input or permission. Attaching a desktop notification command to it lets you work on other tasks without checking the terminal. The entry's `matcher` field controls the scope. An empty `matcher` (`"matcher": ""`) fires on all notification types, while setting it to one notification type makes the hook fire only on that event.